**My MCP server is reachable through an MCP tunnel, or directly on a custom port. Will either work as the URL for a workload authorization grant?**

Neither will. For a `wag` credential in Claude Managed Agents (workload authorization grants are in beta), `mcp_server_url` can't point to an MCP tunnel, and it has to use the default port.

The other rules for the field:

- The URL is at most 2,047 characters long.
- The hostname is public and ASCII, and it doesn't end in a trailing dot.
- No username or password appears in the URL.

It should be the server's `https` URL as declared on the agent. A value like `https://mcp.example.com/mcp` has the accepted shape.